Finding broken calendar connections, approving credit requests and pulling meeting metrics are scheduling tasks that a LeanData admin can hand to Claude. So are looking at live availability, routing and booking meetings, and reassigning them. All of these appear under scheduling operations for admins in the Claude marketplace listing for the LeanData MCP plugin.